**Where a Claude Tag bundle can apply**

A bundle in Claude Tag is a named set of connectors, repositories, allowed domains, plugins, and instructions for one kind of work, and it is not limited to a single location. One bundle can apply in many places in Slack. An Owner has an additional option: applying a bundle to every channel whose name matches a pattern.